`session.status_idle` is the Claude Managed Agents (beta) event that marks a whole session going `idle`, which happens only once no thread is `running`. In a multiagent session, where each agent has its own thread, it can therefore arrive long after a subagent's tool call. Your client need not wait for it. It can act on the outcome of each call as soon as the cross-posted `agent.custom_tool_use` event arrives on the primary thread, the session-level event stream.